# Decision Guide: Errors from the Connector Requests API

The beta Connector Requests API on the Claude platform handles members' requests for directory connectors. A request's status (`BetaConnectorRequestStatus`) is `"approved"`, `"denied"` or `"pending"`. The three errors below all carry HTTP status 400, so the `error_code` is what tells them apart, and two of them depend on a decision already made.

**If the code is `connector_request_approved`,** a denial was not possible. The request has already been approved and nobody is waiting on it. When the aim is to keep members from asking for that connector again, set a Connector Request Block. The error's details have the type `BetaConnectorRequestApprovedErrorDetails`.

**If the code is `connector_request_denied`,** an approval was not possible, because the request was denied and no member is waiting on it. There are two routes:

- Enable the connector in claude.ai's settings.
- Remove any Connector Request Block, wait for a member to ask again, and then approve.

The details for this error are typed `BetaConnectorRequestDeniedErrorDetails`.

**If the code is `too_many_connector_requests`,** do not retry, because retrying will not help. The connector requests outnumber what the endpoint can read in one call. Read the error message, which says which filter, if any, narrows the call. The details type here is `BetaTooManyConnectorRequestsErrorDetails`.

In each of the three details objects, the `error_code` field repeats the code of the error that it belongs to.